**Creating an enrollment link from the command line**

Producing an enrollment link for a user profile's end customer from a shell takes one curl command against the Claude API. The command sends a JSON content type, the version header `anthropic-version: 2026-10-21`, the API key as a bearer token, and a body with the `enroll_end_user` action:

```bash
curl https://api.anthropic.com/v1/user_profiles/$USER_PROFILE_ID/action_urls \
    -H 'Content-Type: application/json' \
    -H 'anthropic-version: 2026-10-21' \
    -H "Authorization: Bearer $ANTHROPIC_API_KEY" \
    -d '{"action": {"type": "enroll_end_user"}}'
```

The endpoint this reaches is Create Action URL in the beta user profiles API.